A real-estate portal rewrites thousands of listings using a home-made queue: a loop that calls Claude, sleeps, and records which listing each call belonged to. The developer wants to hand over the whole pile at once.

The Message Batches API takes a list of requests in its `requests` parameter and processes them asynchronously. Each entry has two parts. A unique `custom_id` identifies the request, so a listing number works well. A `params` object holds the standard Messages API parameters, such as `model`, `max_tokens` and `messages`. One entry for Claude Opus 5.6 looks like this:

```json
{
  "custom_id": "listing-2041",
  "params": {
    "model": "claude-opus-5-6",
    "max_tokens": 1024,
    "messages": [
      {"role": "user", "content": "Rewrite this listing: two-bedroom flat near the park"}
    ]
  }
}
```

The arguments from the old loop move into `params`, and the bookkeeping moves into `custom_id`.